**Turning Claude on in one channel of a workspace where it is off**

A Slack workspace can have Claude switched off for Claude Tag while a single channel has it on. The channel only needs to store `true`, which takes effect there despite the `false` that the workspace stores. To remove the channel's own value later, a caller sends null. The on-or-off setting is called `enabled`, and the Claude API's beta Set Up Slack Channel endpoint accepts it inside `settings`.

```json
{"settings": {"enabled": true}, "slack": {"channel_id": "C0456EFGH", "workspace_id": "T0123ABCD"}}
```